**What happens when the Agent Proxy process fails?**

On a Linux VM, systemd restarts Claude Code's self-hosted Agent Proxy (public beta) after a failure with a 5-second delay, except when the exit status is 78. Stopping has a 30-second timeout, and startup is ordered after `network-online.target`. These behaviors come from `/etc/systemd/system/agent-proxy.service`:

```ini
Restart=on-failure
RestartSec=5
RestartPreventExitStatus=78
TimeoutStopSec=30
```

The same unit defines the proxy as a `Type=simple` service and includes `OOMPolicy=continue`, `KillMode=mixed` and `NoNewPrivileges=yes`.